# Worked example: recovering a stalled tap-mode dictation in the Claude Code CLI

Tap mode in Claude Code voice dictation starts recording on one press of the dictation key (`Space` by default) and sends the prompt on a second press. This example follows one session.

**A space instead of a recording.** Priya has typed half a sentence and taps `Space`. A space appears, because in tap mode the key types normally whenever the prompt holds text and she isn't resuming a stopped recording. She clears the prompt (sending it would also work) and taps again. Had the prompt been empty and the key still typed a space, the fix would have been `/voice tap` to turn tap mode on.

**Silence.** The first recording ends with `No audio detected from microphone`, meaning it started but captured nothing. On her Mac she opens System Settings → Sound → Input, selects the correct device as the default, and checks that its level isn't muted or near zero. The Windows path is Settings → System → Sound → Input.

**Unrecognized speech.** The next attempt gives `No speech detected`. Audio did reach the transcription service, but no words were recognized, so she moves nearer the microphone, reduces background noise, and confirms that the dictation language matches what she speaks.

**Words left in the prompt.** Later she pauses for a long time, and the footer shows `dictation stopped`. That text, like `text kept · enter to send`, signals that the words in the prompt are unsent. She can press `Enter`, or, with the words unedited, place the cursor at their end and tap `Space` to resume. Before v2.1.332, the recording would have stopped after 15 seconds without recognized words or after two minutes, and a transcript of three or more words would have been sent.